Hired for three months, a contractor will improve the book-recommendation kiosk at a bookstore chain. The chain wants him to reach the kiosk's part of its Claude Platform on AWS setup and nothing else.

On Claude Platform on AWS (the Anthropic-operated Claude API with AWS access control), workspaces are the primary IAM resource. A workspace is the container that API requests target, and AWS IAM policies grant or deny access to a specific one by its ARN (Amazon Resource Name):

```text
arn:aws:aws-external-anthropic:{region}:{account-id}:workspace/{workspace-id}
```

The resource segment takes the same `wrkspc_` ID that requests send in the `anthropic-workspace-id` header. Filled in, it looks like this:

```text
arn:aws:aws-external-anthropic:us-west-2:123456789012:workspace/wrkspc_01AbCdEf23GhIj
```

The chain's administrator names the kiosk workspace's ARN in the contractor's policy. Adding or removing users on individual workspaces is not available on this platform, so the IAM policy is the control to use.